A marketing director receives a ruling on her team's plan to generate ad copy with AI. A one-word verdict won't help her explain it to her staff, and a long memo won't get read.

The use-case-triage skill in the ai-governance-legal plugin (anthropics/claude-for-legal) includes a Reasoning field in each output, limited to 1-3 sentences on why the classification was given. What those sentences explain depends on the result:

- For APPROVED, they say what makes the use case safe.
- For CONDITIONAL, they say what creates the risk that the conditions are managing.
- For NOT APPROVED, they say what red line or policy position applies. A red line is a use that the team's practice profile treats as an automatic no.

The skill is meant to classify, flag what's required and route; the deeper analysis belongs to the plugin's `aia-generation` skill, which produces an AI impact assessment.